Chariot, the Claude plugin for nonprofit gift processing, lists a group of tools for properties and policies. The property tools are `create_property`, `assign_property` and `delete_property`. Three more have enum options in their names: `create_enum_option`, `bulk_create_enum_options` and `delete_enum_option`. The policy tools on the listing are `add_policy_section`, `add_policy_clause` and `delete_policy`.